**Q: I shrink screenshots to 1,568 pixels before sending them to Claude. Is that still the ceiling on Opus 4.7, or is there a flag for more detail?**

The ceiling is higher and there is no flag. Claude Opus 4.7 supports high-resolution image input, which raises the maximum from 1,568 to 2,576 pixels on the long edge. Support is automatic, with no beta header.

The added resolution improves performance on computer use, screenshot understanding, and document analysis, so your screenshots are a direct fit.

Budget for the token cost before you drop your resize step. Images sent to Claude Opus 4.7 might use up to approximately 3x more image tokens than they did on prior models.